Huge buttons are all that a bowling alley's lane-management screen contains, so the developer never built a way for Claude to magnify part of the display. She wonders whether the unused ability still takes up input tokens.

It does. In the computer use toolset `computer_toolset_20260801`, the `zoom` member, which lets Claude inspect a region at full resolution, is enabled by default. It is part of the roughly 4,500 input tokens that the toolset's definition adds to a request. Disabling it through `configs` removes about 410 of those tokens:

```json
{
  "type": "computer_toolset_20260801",
  "configs": {
    "zoom": { "enabled": false }
  }
}
```

To check the saving, she can estimate the request in advance with the token counting endpoint, then read the exact count in the response's `usage`.